**Got `model_context_window_exceeded` from the summary call. Now what?**

*Hobby project, very long chat. I finally tried compacting, and the response was empty with that stop reason. Do I just send it again?*

Change the request first. With Claude's on-demand compaction beta (`compact-2026-09-04`), an attempt that returns no `compaction` block tells you why through `stop_reason`, and the fix follows from it: resend with more room or with fewer messages. Your value means the summarization prompt didn't fit, which points to fewer messages. The compaction request must still carry exactly the `messages` of a request you already sent, so pick an earlier, shorter one. A `max_tokens` stop would mean the summary was cut off and needs more room. Retrying is optional: the conversation can also continue with no summary.